**Getting HTTPS for an MCP server that speaks plain HTTP**

Clients have to reach a protected Model Context Protocol (MCP) server over HTTPS, yet the example servers in the MCP authorization tutorial (protocol revision 2026-07-28) serve only plain HTTP. The fix is to place the server behind something that terminates TLS while preserving the request's original `Host` header, namely a reverse proxy or load balancer. If both share one machine, the listen address can stay on localhost, and only the accepted hosts and origins need updating.